**Claude Mythos 5 (not 5.2): where's the launch info?**

It shares a page with Claude Fable 5. Open "Introducing Claude Fable 5" at `https://platform.claude.com/docs/en/about-claude/models/introducing-claude-fable-5.md`, which covers the capabilities, API changes and availability stages of both Claude Fable 5 and Claude Mythos 5. The title names only Fable, so scanning page titles for "Mythos" won't lead you there. You're right to be careful about the version: "What's New in Claude Fable 5.2" is a separate Claude Platform page, and it covers Claude Fable 5.2 and Claude Mythos 5.2. To read the Claude Mythos 5 material as Markdown:

```bash
curl https://platform.claude.com/docs/en/about-claude/models/introducing-claude-fable-5.md
```